**Q: All ten of our Premium seats on Claude Enterprise are taken. I want Dana (Premium) and Luis (Standard) to trade. Do I have to buy an eleventh seat?**

No purchase is needed if you free a seat first. On a legacy seat-based Claude Enterprise plan, the "No seat assigned" option keeps a member in the organization without a seat. In **Organization settings > Members**, work in this order:

1. Set Dana to "No seat assigned," which releases one Premium seat.
2. Set Luis to "Premium," and he takes the released seat.
3. Set Dana to "Standard."

The order matters, because moving Luis to Premium while all ten are assigned triggers the purchase prompt. Dana can't use Claude until step 3 gives her a seat again.